**Overview first, then each input in full**

Someone approving test cases for a Claude-powered app needs to scan the whole set and also read the exact wording of every input. A markdown file serves both needs in order. It opens with one row per case under the columns `id`, `tags`, `expected` and the attached file's path, where there is one. One section per case follows, holding the input text inside a fenced block. This arrangement is the default markdown layout for eval input review.